Brokered sign-in, meaning sign-in through the OS identity broker on Windows or macOS, has two prerequisites for the local Microsoft 365 connector in Claude Desktop on 3P. Every device must meet the broker's device requirements, and the Entra app registered for local mode must list the broker redirect URI for each operating system in the deployment. One URI does not belong there: if `msauth.com.anthropic.claudefordesktop.helper://auth` appears in the registration, remove it, since Claude Desktop does not use it.